Cowork, on Claude's Team and Enterprise plans, runs tasks for members either in the cloud on Anthropic's infrastructure or locally on a member's computer. It carries unique risks for two reasons: it is agentic, meaning Claude takes actions to carry out a task, and it has internet access. Prompt injection attacks, in which instructions planted in content that Claude reads try to redirect what it does, are one of those risks. This applies to organizations whose members still see Chat and Cowork as separate options.